Every time a customer wanted a different tone, a developer at a marketing agency cloned the copywriting agent and edited the copy. She now has dozens of near-identical agents to maintain.

Claude Managed Agents on Amazon Bedrock (beta) lets her keep one agent and adjust it per session. In `POST /anthropic/v1/sessions`, she sends `agent` as an object with `type: "agent_with_overrides"` and the agent's `id`. She may override `mcp_servers`, `model`, `skills`, `system` and `tools`. Each field she provides replaces the agent's value for that session alone, and the agent resource stays unchanged. The optional `version` selects a specific agent version; omitting it or sending null uses the latest.

```json
{
  "agent": {
    "type": "agent_with_overrides",
    "id": "<agent ID>",
    "version": 3,
    "system": "Write in a formal, concise tone."
  },
  "environment_id": "<sandbox ARN>"
}
```